Showing what follows from a choice, and only when the reader makes that choice, is handled by a condition on the element that describes the consequence. The condition compares the name of a `doc-ask` decision control with a value: `=` matches it, `!=` negates it, `~` tests whether the answer contains it, and `&&` is supported as well. Any element in an html-plan page can carry one. The attribute is `data-if`, part of the html-plan plugin in Anthropic's claude-plugins-community repository.

```html
<label><input type="radio" name="retry" value="no"> No <small>the user presses “Try again”</small></label>
<div data-if="retry=no"><doc-note tone="warn">Then claim 4 fires on the first failure.</doc-note></div>
```